**One URL in three places**

Three values must line up before Anthropic can validate a SPIRE workload's token in `discovery` mode: the issuer written into the token, the host that publishes the signing keys, and the URL registered as a federation issuer. Anthropic's Workload Identity Federation check depends on all three, since it looks up the registered issuer by the token's issuer claim and then fetches keys through the discovery document found there. The token is a JWT-SVID (a signed workload JWT), and its `iss` value comes from `jwt_issuer` on SPIRE Server. The publishing host is set by `domains` on the SPIRE OIDC Discovery Provider.